A team behind a legal-research assistant already runs its agent on Claude Managed Agents with approval rules, a spending cap, helper agents and tracing. They want to turn on async tools and worry that something must be given up.

Nothing on that list has to go. Claude Managed Agents is in beta (header `managed-agents-2026-04-01`), and its async tools work with permission policies, session budgets, subagents and advisors, workflow runs, defined outcomes, MCP servers, self-hosted sandboxes, session webhooks, web fetch, scheduled deployments and OpenTelemetry spans.

Most of these carry extra rules once async tools are on, and two affect setup directly. A team that runs a self-hosted sandbox must update its worker first. A team that listens to session webhooks should expect that a call might get no webhook, so a webhook is not a dependable signal for every call.